A game developer named Tomasz keeps some project files as links that point to shared assets elsewhere on his disk. After an experiment goes badly, he wants to roll his Claude Code session's file changes back, and he wonders whether the rollback will reach through those links and alter the shared originals.

Since Claude Code 2.1.216, it does not. That release changed the `/rewind` command so that it no longer restores or deletes files through symlinks or hard links at tracked paths. Those paths are skipped, and `/rewind` reports how many it skipped.

Tomasz types:

```
/rewind
```

He then reads the reported count. A count above zero tells him that some linked paths were neither restored nor deleted, so anything he wants changed at those paths is his to handle separately.